**I figured I'd turn the camera and mic on first so they're ready, then join the Zoom session. Is that what the Zoom plugin's Android Video SDK pattern recommends?**

No, it recommends the reverse. The Android session join pattern in the partner-built Zoom plugin's Video SDK skill, in the anthropics/knowledge-work-plugins repository, says: "Start local media after join success." Local media here means the device's own video and audio. In the Kotlin example, both are started only after the result of `videoSdk.joinSession(...)` has been checked, with video first and audio second:

```kotlin
check(joinResult.isSuccess) { "Join failed" }

videoHelper.startVideo()
audioHelper.startAudio()
```

These two calls are the last lines of the `joinVideoSession` function. If the join check fails, neither `videoHelper.startVideo()` nor `audioHelper.startAudio()` is called.